# The Simulation Brief in Clinical Trial Forecast

Clinical Trial Forecast is a skill in Anthropic's anthropics/life-sciences GitHub repository that estimates the probability that a registered clinical trial meets its goal. It runs in Claude Science, and separate sub-agents handle each step. In the model phase a Monte Carlo simulation is built and then reviewed by a critic. The file `prompts/sim_brief.md`, called the simulation brief, tells the agent that builds the simulation what to produce.

The brief is a template, and its opening lines are mostly placeholders:

```
Model: {{target_description}}.
Technical success: {{success_definition}}.
Project: {{indication}} · asset: {{asset}} · report goal: {{goal}} · decision: {{decision}}.
```

These slots hold the model to build, the definition of technical success, the indication, the asset, the goal of the report and the decision. A seventh placeholder, `{{n_sims}}`, appears later in the run command and holds the number of simulations.

The authority for the model is the parameter sheet, `params.json`. The agent is told to implement that sheet literally. When the sheet can be read in more than one way, the agent picks the simplest faithful interpretation and writes the choice down twice: once in `run_log.txt` and once in the report's "Implementation choices" table.

Five deliverables come out of the step, and all of them go in the directory that holds `params.json`. They are `simulate.py`, `results.json`, `figures/*.png`, `sim_report.md` and `run_log.txt`. The brief does not list the keys that `results.json` must contain; it points to the separate sim_build instructions for those. Of the five, `sim_report.md` is the simulation chapter of the report. Its order is fixed, with plain language coming first, numbers second and code last.